Clever monitoring can die silently, and Anthropic's On-Call Kit holds that coarse rules unable to fail that way are the better choice. This reasoning decides what a new service receives ahead of its launch: conservative starter alert rules, and never a monitoring routine. The work is divided between Claude, which proposes the rules by analogy to the closest service already running, and a human, who does the installing. The requirement is part of the paging policy in the kit's ONCALL.md template.